**Q: I want Notion rows due in the coming week without calculating dates myself. I believe there's a built-in relative filter that needs no date value?**

There is. The Notion API reference in the notion-api skill of Anthropic's claude-tag-plugins repository lists seven relative conditions for `date` properties: `past_week`, `past_month`, `past_year`, `this_week`, `next_week`, `next_month` and `next_year`. Each takes `{}` as its value.

A `date` property's value has the shape `{start, end?, time_zone?}`. Besides the relative conditions, it supports `equals`, `before`, `after`, `on_or_before`, `on_or_after`, `is_empty` and `is_not_empty`. Properties of type `created_time` and `last_edited_time`, whose values are ISO8601 strings, use date conditions too.